**Questions developers ask about sizing Claude prompts**

*How do I find out how many tokens my prompt uses on Claude?*

Send it to the Claude API's `count_tokens` endpoint at `POST /v1/messages/count_tokens`. Tokens are the units into which a model's tokenizer divides text, and this endpoint counts them accurately for Claude models.

*Why does a counting request need a model ID?*

The counts are model-specific. If the application will run inference (the call that generates a response) on `claude-opus-5-6`, the counting request should name `claude-opus-5-6` too.

*I already have `tiktoken` installed. Is it close enough?*

No. `tiktoken` is OpenAI's tokenizer, and it should not be used for Claude. On typical text its result falls about 15-20% short of the Claude token count. On code or non-English input, the shortfall is much larger.

*Would `gpt-tokenizer` do better?*

It would not. An estimate from `gpt-tokenizer`, `tiktoken` or any similar tokenizer is wrong for Claude, so swapping one for another leaves the problem in place. The accurate route is the `count_tokens` endpoint.

*My project is written in TypeScript. What do I call?*

The Anthropic TypeScript SDK exposes the endpoint as `countTokens` on `client.messages`. Pass the model ID and the messages, await the call, and read `.input_tokens` from the result:

```typescript
const result = await client.messages.countTokens({model, messages});
console.log(result.input_tokens);
```

Here `client` is the SDK client, `model` holds the ID used for inference, and `messages` holds the text being counted.